Three functions make up the thin HTTP wrapper behind a surf-forecast agent that remembers each surfer's favorite breaks. The maintainer likes every function's comment to say how the platform handles data for the path it calls, and these three comments are still blank.

The agent runs on Claude Managed Agents and uses memory stores, the beta feature that preserves information across sessions. The data handling terms listed for Managed Agents memory apply to these endpoints:

* `/v1/agents`
* `/v1/sessions`
* `/v1/environments`

One comment fits all three functions. The endpoints are not eligible for HIPAA, the US health-information law, and that status covers all Managed Agents sub-features. They are also not eligible for zero data retention (ZDR), apart from self-hosted Managed Agents under Legacy ZDR. For the sessions function, the maintainer can add that sessions are stateful resources whose transcripts persist until deleted.